**Full onboarding in TRES Finance, stage by stage**

The TRES Finance plugin for Claude Code includes `tres-onboarding`, a skill that orchestrates other skills to set up a new entity. It is meant to run only when the user explicitly asks for full onboarding, and it follows a fixed order.

**Stage 1: wallets upload.** The `tres-wallets-upload` skill brings multiple on-chain wallets or exchange accounts into TRES, either from a CSV/Excel file or typed in by hand. It walks through wallet type selection, input collection, validation, an editable HTML preview, exchange credential collection and batched creation via the TRES MCP API. Older docs may call it `wallets-upload-v3`; that is a legacy alias, and `tres-wallets-upload` is the current skill ID.

**Stage 2: data collection commit.** A "Commit" is TRES's term for on-chain data collection. The `tres-data-collection-commit` skill triggers one for wallets that are already onboarded, which pulls balances, syncs wallets and refreshes on-chain data. Its place is after `tres-wallets-upload` and before `tres-asset-balance-validation`.

**Stage 3: balance validation.**

**Stage 4: reconciliation gaps.**

**Stage 5: cost basis.** The `tres-cost-basis` skill handles cost basis end-to-end through the TRES MCP. Its scope takes in strategy (FIFO, LIFO, AVG and others), triggering recalculation, per-asset results, financial issues, missing fiat fixes, reevaluations/impairments, spec-ID rules and exports of cost basis reports.

**Stage 6: contacts.** Contacts for counterparties are exported and imported.

**Stage 7: rollup rules.** The pipeline ends with the rules that apply to sub-transactions.